**Headers of Activate External Storage**

The Claude API's beta Activate External Storage method, which verifies pending External Storage (a bucket in the organization's own cloud account) and makes it available, defines two headers. `anthropic-version` is an optional string. `anthropic-beta` is an array of `AnthropicBeta` values. Anthropic's example curl requests, both for `api.anthropic.com` and for Claude Platform on AWS, set them as follows:

```bash
-H 'anthropic-version: 2026-10-21' \
-H 'anthropic-beta: efs-2026-10-01'
```